**Q: Plain rented server, no OIDC tokens, no identity provider. How should it authenticate to Claude?**

Use a Developer API key, a secret that you create and send with each Claude API request. The Claude Console labels it simply "API key."

Workload Identity Federation (WIF), the method that gives servers, clusters, and CI jobs short-lived tokens, doesn't fit this host. WIF depends on an identity provider, a service such as AWS, Google Cloud, Kubernetes, or GitHub Actions that gives your code a signed token saying what it is. When the host issues no such token, a Developer API key is the credential to choose. A Developer API key can reach one workspace or several.